A resumed Claude Agent SDK agent can answer from files it read in an earlier run and miss a file added since. The Claude Cookbook's Python scheduled repository reviewer prevents this by opening its follow-up prompt with a fresh look at the repository:

```python
"later. List the repository's files again, then read the source files as "
"they stand now. Answer from the most recent review you did in this "
```

After that, the agent must put the earlier review's id in `previous_review_id` and its finding ids in `previous_finding_ids`, keep old ids on findings that persist, place obsolete ids in `resolved`, add new problems as new findings, and echo the current id as `review_id`. The recipe stores this text as `FOLLOW_UP_PROMPT`.